**Q: First command after installing litigation-legal? And do I lose my setup when the plugin updates?**

Start with the cold-start interview, which is the first run of the Litigation Counsel Plugin in anthropics/claude-for-legal:

```
/litigation-legal:cold-start-interview
```

The interview writes the house practice profile, a description of your risk calibration, dispute landscape and house style that persists across every matter. Updates do not wipe it. The configuration is stored at `~/.claude/plugins/config/claude-for-legal/litigation-legal/CLAUDE.md`, and the plugin's README states that it survives plugin updates.